A wedding planner is about to choose how much access Claude gets to her vendor notes. Before deciding, she asks a direct question: can it only add things, or do its tools also cover changing, moving and deleting what is already there?

Her notes are in Roam Research, an outliner-based note-taking tool that keeps pages and blocks in graphs. The Roam Research connector's listing on claude.com shows its tools, which include these ten:

```
create_page
create_block
update_page
update_block
move_block
delete_page
delete_block
add_comment
append_to_daily_note
setup_new_graph
```

The list has update, move and delete tools as well as create tools. The planner keeps control over their use, because she chooses each graph's access level and can adjust it at any time, and every change that Claude makes is attributed to a distinct "(AI)" author.